The `reason_code` enum, carried by Access Transparency events on the Claude Platform Compliance API, is a closed set of four. With `safety_review`, content was viewed as part of a usage-policy or safety investigation. With `incident_response`, it was viewed while investigating an incident affecting your organization. A value of `policy_violation_investigation` means the content was preserved during a Trust and Safety policy-violation investigation, and `csae_report` means it was preserved as evidence for a child safety (CSAE) report. If Anthropic introduces another code, it will update the Access Transparency page.